**Yes, and switch to auto mode**

**Yes, and switch to auto mode** is an option on a Bash command's permission prompt in the Claude Code CLI, v2.1.247 or later. Selecting it approves the command and switches the session to auto mode, where a classifier model reviews actions. It appears in Manual and `acceptEdits` modes when auto mode is available. PowerShell tool prompts don't have it. Neither do prompts forced by an `ask` rule or a hook, since auto mode would still show them.